A freelance consultant, Anneke, looks after databases for three clients. One runs MySQL, one runs PostgreSQL, and the third is considering splitting its Postgres data across shards. She wants to know whether one add-on for Claude brings expertise in all of these systems, or only a connection to live data.

The PlanetScale plugin in the Claude marketplace has two parts. One is an authenticated MCP server that connects Claude to PlanetScale databases. The other is a set of expert database skills, which cover four systems: MySQL, PostgreSQL, Vitess and Neki. Neki is PlanetScale's sharded Postgres offering, so it is the one that bears on her third client's plans.

Anneke gets the skills by installing the plugin, since they are included with it. She then asks in natural language, for example with the listing's prompt "Help me design an index strategy for this query pattern".